**Academy Enrollment (Claude API)**

An Academy Enrollment, in the Claude API, shows the progress of one member of an organization in one Claude Academy course. Each enrollment therefore pairs a single person with a single course. These records are what the List Academy Enrollments endpoint returns for the organization's members:

```
GET /v1/organizations/academy/enrollments
```

That endpoint is part of the beta organization section of the Claude API reference.